**Q: Is `items.paused_reason.error.error` a typo? I expected the error type directly under `paused_reason.error` in the Anthropic Terraform provider.**

The doubled name is real. In the `anthropic_beta_deployments` data source, `paused_reason` explains why a deployment is paused, and one of its two branches is `error`. That branch, `items.paused_reason.error`, contains a nested read-only attribute that is also called `error`, described as "The failed run's error." The specific error types sit one level further down, inside that inner attribute. For example, the type `skill_not_found_error` has the path `items.paused_reason.error.error.skill_not_found_error`, with `error` written twice.